**data-consolidate: recognizing routings and operation actuals**

In Claude for Manufacturing, the data-consolidate skill identifies routing files and operation-actuals files by their headers. A routing carries part, operation sequence, work center, and a setup and run standard. An actuals file carries a production work order, an operation, and the hours booked against it. The signatures are kept in `reference/join-keys.md`, under *Routings and operation actuals*. If a file resembles either type but lacks a signature column, the skill names it as unrecognized and does not load it with the gap filled.